**Q: New to this, sorry. I scheduled a Cowork task for overnight. Do I have to leave my laptop open for it to run? We have a Team plan.**

Not if the session runs in the cloud. On Team and Enterprise plans, Claude Cowork sessions in the cloud execute on Anthropic's infrastructure instead of your own machine, so a scheduled task still runs when the laptop is closed and none of your devices is online. Cloud sessions also let work continue across desktop, web, and mobile. The alternative is a local session, where Claude's work runs on your computer. Cloud sessions are on by default on Team plans unless an owner has turned them off; on Enterprise plans they start off.